**How many server certificates does a tunnel with five routes need?**

One is enough. MCP tunnels on Claude Platform (research preview) ask that the proxy's server certificate include, in its Subject Alternative Name, a DNS name that matches the route followed by the tunnel's base domain, written `<route>.<tunnel-domain>`. A team issuing from its own PKI can satisfy this for `wiki`, `search` and every other route at once by using the wildcard entry `*.<tunnel-domain>`.